# Support Reply: "Can I Fix the Prompt and Region Pin on My Open Session?"

Thanks for the details about your Claude Managed Agents session (beta, header `managed-agents-2026-04-01`). Here are your three questions in order.

**The system prompt.** The agent's configured `system` field is fixed for as long as the session lives. You can add to the instructions, though: send a `system.message` event, which appends system-level guidance on models that support it. To replace the prompt outright, create a new session and pass agent configuration overrides at creation. The same mechanism lets one session use a different `model` or different `skills` than its agent.

**The `inference_geo` pin.** This pin belongs to the model configuration, which cannot change mid-session. You have two opportunities to control it. Set it when you save the agent, or set or clear it for a single session through a `model` override when you create that session.

For reference, a session update can change only `tools` and `mcp_servers` in the agent configuration, and it requires an `idle` session with no open workflow run.

**The old session.** If you start over, the first session's transcript remains. Sessions are stateful resources, and transcripts persist until you delete them. For that reason Managed Agents is not eligible for ZDR, apart from self-hosted Managed Agents under Legacy ZDR. Delete the abandoned session when you no longer want its transcript.